A release checklist at a patent-drawing annotation company has two boxes for one engineering client whose special data handling is ending: "change routing" and "email the client." The developer wants to know which to tick first.

The email goes first. The client is an end customer that Anthropic approved for zero data retention (ZDR), and the company serves it through a Claude API workspace with ZDR. A platform that stops offering ZDR to an end customer tells that customer first. Only afterward does it move the customer's requests.

The destination is the workspace with 30-day retention, the second of the two workspaces a platform keeps on this path and the one that handles all end customers who aren't approved. Because a request sent through the wrong workspace returns no error, the API won't flag a routing change that was missed.